**One header from my marketplace's archive entry never reaches the server. Bug?**

Probably not. Plugin entries in a Claude Code `marketplace.json` catalog aren't permitted to set request-routing or identity headers in `plugins[i].headers`. When an entry lists one, Claude Code removes it at download time, so the request goes out without it.

Run `claude plugin validate` on the marketplace root to confirm. It names the header in a Warning tied to `plugins[i].headers.<name>`:

```
Header "x" is a request-routing/identity header that catalog entries may not set; Claude Code drops it at download time.
```

The level is Warning rather than Error, so look through the warnings as well, and take the named header out of the entry.